Three engineers message Oyelaran, who runs his company's Claude apps gateway, on the same afternoon. Each pastes a Claude Code error that begins `Gateway refused the request` and ends with `API Error: 403 ...`. He needs to work out whether his own configuration blocked them or something further along did.

A 403 on a gateway session has two possible origins. One is an access control rule on the gateway itself: it returns a 403, and the gateway's audit log records that refusal together with its reason. The other is the upstream behind the gateway, whose authorization denial the gateway passes through.

Oyelaran therefore looks up each request, checks the audit log for a recorded refusal and reason, and reads the `API Error:` tail, which carries the refusal the gateway returned. Telling the engineers to sign in again would not clear either kind of refusal.